A product analyst at a fintech company spends the morning on long chats and tasks, then opens a Code session after lunch and hits a limit partway through a refactor. She had assumed that coding came with an allowance of its own.

Her company's Claude Desktop on 3P configuration sets a token budget through two keys, `inferenceMaxTokensPerWindow` and `inferenceTokenWindowHours`. That budget is shared across chats, tasks and Code sessions, so the morning's work drew on the same pool as the refactor. It is enforced at two points, before each turn and while a turn runs, so the limit can take effect in the middle of a turn as well as at its start.

Both keys are always applied, and her own Claude Code settings cannot override them. A larger budget has to come from the administrator.